The MCP Transports Working Group (WG), part of the Model Context Protocol project, gives its WG Leads autonomous authority over three decision types: meeting logistics and scheduling, proposal prioritization within the WG, and triage and closure of in-scope SEPs (solutions presented to Core Maintainers). SEP triage and closure must come with a documented rationale. Technical design within scope is settled by WG consensus, and approval of a WG Member comes from WG Member sponsors.